With Claude Platform OAuth, a product asks for something and the person approves the request with their Claude account. Users who already have Claude can then sign up without creating a new password, or pay for usage through their own organization. The service is a Beta Service: prerelease software provided under the developer's agreement with Anthropic, such as the Commercial Terms of Service, and under the Service Specific Terms. Its endpoints, parameters, and behavior can change while the beta lasts, and it might not be suitable for production use.